A sub-agent defined as an "assistant that does everything" amounts to a second main agent, and for that reason Anthropic's Agent SDK workshop (anthropics/agent-sdk-workshop) counts it as a poor design. A narrow role such as "fact-checker" or "researcher" is a better thing for the main agent to delegate to. The workshop's term for this kind of role is focused and single-responsibility.